Most deal teams will actually open the Excel file, according to Anthropic's guidance for its tabular-review skill, so that workbook has its own written definition. The definition lives at `corporate-legal/skills/tabular-review/references/excel-output.md` in the anthropics/claude-for-legal repository on GitHub and is titled the Excel Output Spec. Its skill is part of the Corporate Counsel plugin (corporate-legal), which covers in-house corporate counsel workflows.